A tool reply saying that the account has no active plan is one trigger for a setup skill in the AI Lawyer plugin on the Claude marketplace. The same skill is meant for someone who has only just connected AI Lawyer, or who asks how to begin or what it is able to do. Its purpose is setting up and trying AI Lawyer once connected, and its name is get-started.